A business analyst reran a cell in the Skills Cookbook from anthropics/claude-cookbooks, hoping to compare the new report with the one he generated earlier. The earlier file is gone, and the download summary shows `[overwritten]` beside its name.

This is the default behavior described in the cookbook's guide, `skills/CLAUDE.md`. When generated files are downloaded with `download_all_files()`, a helper from `file_utils.py`, existing files are overwritten. The `[overwritten]` label in the summary signals that a file already existed when the download ran.

To keep earlier files intact on future runs, the analyst sets `overwrite=False`, which the guide says prevents the overwriting. Without that setting, each repeat download replaces a file that is already there.